"Valid legal process" is the standard that Anthropic applies before disclosing customer or end-user information in response to a government request. A validly issued subpoena is one example of it, and a validly issued warrant is another. Requests that lack such process do not lead to disclosure, apart from one exception in Anthropic's policy: an emergency that Anthropic believes may result in imminent physical harm or death, where providing the information without delay may avert that emergency.